**Q: My backend runs on a plain VPS that issues no identity tokens. With all the token-based options for the Claude API now, are API keys still a valid choice?**

Yes, and your server is one of the two cases where a Developer API key is the method to pick. The first is a server with no identity provider, since Workload Identity Federation depends on a service that gives the workload a signed token. The second is any tool that asks you to supply a key.

A Developer API key is a secret you create and send with each request. It can reach either one workspace or several, whereas CLI sign-in, Workload Identity Federation and App Attest each cover a single workspace. In the Claude Console it is labeled simply "API key" and listed on the **API keys** page.